Each major release line of the `anthropic` package, Anthropic's Python SDK for the Claude API, is tied to one Claude API version: whichever version was current when that major version came out. Installing a later major version is therefore the way to move a Python application onto a newer API version. Release 2.0.0 is an example, since it is the first to send requests with `2026-10-21`. Anthropic publishes a guide titled "Migrating to API version 2026-10-21" that covers how to make that upgrade.